**Q: How can I tell whether a given Claude feature will work through Microsoft Foundry before I design around it?**

Start with what Foundry lacks entirely. Most Claude features are supported, but these six are missing whether the deployment is hosted on Azure or hosted on Anthropic: Claude Managed Agents, the Advisor tool, the Message Batches API, the Models API, the Admin API, and the Compliance API. Server-side fallback (the `fallbacks` parameter), Signing in with Claude, and the `/v1/user_profiles` endpoints are unsupported on Foundry as well.

For anything else, open that feature's page and read its **Availability** section. It states whether Foundry supports the feature and with which hosting option. The second detail matters, since features such as the Files API work only on deployments hosted on Anthropic.